**Why Extensions is missing from Claude desktop app settings**

When settings in the Claude desktop app show no **Extensions** entry, your organization may have turned the feature off, since doing so hides it. An organization can also leave it on while restricting what members can install. Being signed in to claude.ai is a further condition for installing. These rules apply to desktop extensions, the MCPB-packaged MCP servers that run locally on your device.